**Q: I'm a 1L and honestly dreading being called on in class. Is there something in Claude for Legal that helps me get ready beforehand?**

Cold Call Prep is built for that. Run `/law-student:cold-call-prep` and it predicts the professor's questions and drills you on them before class. It is part of the `law-student` plugin in Anthropic's Claude for Legal, which has two more agents for class preparation. Case Briefer (`/law-student:case-brief`) briefs a case in the format you prefer. Outline Builder (`/law-student:outline-builder`) works from your class notes and casebook to build a new outline or extend an existing one, also in your own format.